The Snyk Security plugin in the Claude marketplace lists six tools for scanning and for bills of materials:

```
snyk_code_scan
snyk_sca_scan
snyk_iac_scan
snyk_container_scan
snyk_sbom_scan
snyk_aibom
```

Among the abbreviations in these names, SCA means Software Composition Analysis, IaC means Infrastructure as Code, and SBOM and AIBOM refer to Software and AI Bills of Materials. Five of the six names end in `_scan`, with `snyk_aibom` the exception.